**Checking a `bash` tool use after the fact**

An agent in a Claude Managed Agents session used `bash`, and you need the exact input and output of that call. If OpenTelemetry tracing ran with Full content, the mode that exports prompts and responses, open the span for that tool use, shown as `anthropic.tool_use bash`. Note that the two attributes have different prefixes. The result is stored as `anthropic.tool_result.content`, while the arguments are stored as `gen_ai.tool.call.arguments`.